# Preparing container images for PHP, Ruby and Rust callers of Claude Platform on AWS

Suppose three small services, one per language, each read an AWS access key and secret key from their own configuration and pass them to the Claude Platform on AWS client (beta). Each image needs the right packages, the right option names and a region.

## Packages

```bash
# PHP: provides Anthropic\Aws\Client
composer require anthropic-ai/sdk aws/aws-sdk-php

# Ruby: provides Anthropic::AWSClient
gem install anthropic aws-sdk-core

# Rust: provides aws::Client
cargo add anthropic --features aws
cargo add tokio --features macros,rt-multi-thread
```

PHP and Ruby pair the Anthropic package with an AWS package. Rust enables the `aws` feature of the `anthropic` crate and adds `tokio`.

## The key pair

An explicit pair makes the client sign requests with AWS SigV4. PHP takes it as `awsAccessKey` and `awsSecretAccessKey`. Ruby takes `aws_access_key` and `aws_secret_access_key`, so Python's `aws_secret_key` spelling should not be copied into Ruby code. Rust uses `Auth::provider()` with `aws_credential_types::Credentials`.

## The region

A region given at creation comes first: `awsRegion` in PHP, `aws_region` in Ruby, `.region()` in Rust. Without it, all three clients read `AWS_REGION` and then `AWS_DEFAULT_REGION`. Rust has one more step, the AWS config file, which it shares with the TypeScript SDK. The PHP and Ruby lookups end at the environment variables, so mounting a config file is not a way to give them a region.

Setting `AWS_REGION` in each container covers all three services with one mechanism. A workspace is bound to a single AWS region, so the value should be the region of the workspace being called.